A platform administrator, Ingrid, keeps a hand-edited spreadsheet of which Claude models run in which AWS regions. Developers consult it before every project, and a request still breaks whenever someone connects from the wrong place.

Inference profiles on Amazon Bedrock remove the need for that spreadsheet. A profile knows the regions where its model is available, such as us-west-2 and us-east-2, and AWS automatically sends a request made with it to one that hosts the model. This works even when the client itself connects from another region, such as us-east-1.

Her developers pass the profile ID where the model ID goes. In Python with boto3, using the profile for Claude Haiku 4.5:

```python
import boto3

client = boto3.client("bedrock-runtime", region_name="us-east-1")
response = client.converse(
    modelId="us.anthropic.claude-haiku-4-5-20251001-v1:0",
    messages=[{"role": "user", "content": [{"text": "What's 1+1?"}]}]
)
```

Profile IDs are copied from the "Cross-region inference" page of the Bedrock console.